The SCIM2 reference file `scim2.md`, in the rest-api skill of the Zoom Plugin for Claude (Anthropic's knowledge-work-plugins repository), is meant for endpoint discovery and inventory of the Zoom SCIM2 API. It distinguishes its role from that of the skill's `examples/` directory, which it refers to as `../examples/`. That directory is for orchestration patterns and is not the canonical source of path names.